`platform_agent_deployment_archived` and `platform_agent_deployment_deleted` are two distinct activity types in the compliance activity feed that the Claude API serves at `GET /v1/compliance/activities`. The type `platform_agent_deployment_archived` says that an agent deployment was archived on the API platform. The type `platform_agent_deployment_deleted` says that a deployment was deleted from the API platform. Their objects are `PlatformAgentDeploymentArchived` and `PlatformAgentDeploymentDeleted`, and each names the affected deployment in `deployment_id`.